**`imchat:bot`**

`imchat:bot` is the typical "scope" for the Zoom Chatbot API, the bot-level API that authenticates with client credentials. According to the team-chat skill in the partner-built Zoom plugin (Anthropic's knowledge-work-plugins repository), it is added by enabling the Chatbot feature on the Zoom app. The skill itself puts the word "scope" in quotation marks when it lists `imchat:bot`.